Being allowed to update a session does not by itself permit archiving one of its threads on Claude Models on Google Cloud (Anthropic managed). `POST /v1/sessions/{session_id}/threads/{thread_id}/archive` is outside the reach of `sessions.update`. It shares an IAM permission with `POST /v1/sessions/{session_id}/archive`, the route that archives a complete session. A caller limited to `roles/claude.viewer` can use neither route, because the Viewer role lacks the permission they need, `sessions.archive`.